**Q: Using Claude Haiku 5.5. Syntax for making it call one specific tool?**

Set `tool_choice` in the Messages API request to the type `tool` and give the tool's name:

```json
{
  "tool_choice": { "type": "tool", "name": "get_weather" }
}
```

On Claude Haiku 5.5 (`claude-haiku-5-5`), or another model that accepts forced tool calls, this value forces a call to `get_weather`. If any one of your provided tools would do, the type `any` forces a call without naming one.

Check model support before reusing the value elsewhere. Claude Fable 5.2 and 5.1, Claude Mythos 5.2 and 5.1, Claude Opus 5.6 and 5.5, and Claude Sonnet 5.6 and 5.5 return a 400 error for it. A call also can't be forced on any model when manual extended thinking (`thinking: {"type": "enabled"}`) is on.